**Letting Claude click the Dock or the desktop**

A task on a Mac may need Claude to click something in the Dock, on the desktop, or in a Finder window. With computer use in the Claude Code CLI (macOS 14 or newer, public beta on Team and Enterprise plans), the app to allow for those clicks is Finder. Before choosing **Allow for this session**, note the prompt's warning that this access covers opening, changing, or deleting any file, plus running apps and scripts.